After a new permission error appears, a law office's Claude Owner and its Microsoft Global Administrator disagree: approve just what's needed, or everything at once? The Microsoft 365 connector supports both.

To approve only the permissions the tools need, the Owner runs the permission check from Claude (**Test permissions**, on Team and Enterprise plans).

To approve every permission the connector requests, the Global Administrator opens the admin consent link for **M365 MCP Server for Claude** and accepts. `YOUR_TENANT_ID` is the Directory (tenant) ID in **Entra admin center > Overview**:

```text
https://login.microsoftonline.com/YOUR_TENANT_ID/adminconsent?client_id=07c030f6-5743-41b7-ba00-0a6e85f37c17
```

Selecting **Grant admin consent** on that app's **Permissions** page in the Entra admin center approves the same list. The full list includes permissions that let Claude change content.